A junior banker at a mid-sized firm rebuilds every deck from the same branded PowerPoint file and wants Claude to keep that format in a form it can reuse. Anthropic's GitHub repository anthropics/financial-services has a slash command for this, called ppt-template. It belongs to the financial-analysis vertical plugin, one of the repository's bundles of skills, slash commands and data connectors, and it is defined in this file:

```
plugins/vertical-plugins/financial-analysis/commands/ppt-template.md
```

Its stated description is "Create a reusable PPT template skill from a PowerPoint template file". The banker supplies the firm's template, and the command directs Claude to turn it into a self-contained PPT template skill. The result is a packaged skill built from that one file, which the banker can use again for later presentations.